Proactivity is the word Sophie Cornay, Business Unit Manager of Qonto's AI Lab, uses for the company's medium-term ambition for its AI agents, whose most complex work runs on Claude. "The next step is moving to proactivity," she said in Anthropic's case study on Qonto. It means pulling the user in when their attention is required or when there is an alert, instead of having them go into the Qonto banking and bookkeeping app to perform tasks. Cornay said Qonto believes that going into the app for tasks may at some point disappear.